Every tool handed to a Claude agent adds a schema to what the model holds, and every turn that calls a tool leaves an output behind in the history. On Claude Platform those two items are tool definitions and accumulated `tool_result` blocks, and both consume the context window. The risk falls on long-running agents: a large number of tools, or a large number of turns, can use up the context while work on the task is still unfinished.